Waiting at an airport gate, Olu wants to carry on with Claude Code work from his phone. Out of terminal habit he types `/resume` into the Claude app, and it doesn't work.

His app isn't broken. `/resume` is a local-only command, and local-only Claude Code commands don't work from the Claude mobile app for iOS or Android.

To reach a session from the phone, Olu taps **Code** in the app's navigation and opens one there. For work on his laptop, he uses Remote Control, which connects the app to a session running on his own machine. He starts it on the computer with `claude remote-control`, or runs `/remote-control` in an open session, and then picks the session from the app's list. The computer has to stay on with Claude Code or the Desktop app running.